During code review at a prosthetics clinic software vendor, a pull request adds a new Claude API capability to the fitting-notes service. The author comments that the company's data agreement with Anthropic already covers the API, so nothing needs checking.

The reviewer is right to pause, because Anthropic's arrangements apply one feature at a time. HIPAA readiness, the arrangement for protected health information, covers eligible features of the Claude API at `api.anthropic.com`. Legacy zero data retention (Legacy ZDR), under which prompts and responses are not stored at rest after the response returns except to comply with law or combat misuse, covers eligible features of the Claude Messages and Token Counting APIs. The feature eligibility table lists which features each arrangement covers. Before merging, the author finds the new feature in that table and confirms coverage under the arrangement that the vendor holds.